Tool handlers in the Go SDK's beta tool runner (`BetaToolRunner`, `toolrunner` package) are the functions that execute the tools Claude calls through the Claude API. All handlers for a single turn run concurrently. An approval gate, meaning a check inside a handler that allows or denies the call before the work starts, can therefore be entered by several calls at once and must be safe to call in parallel.